`headers` and `headersHelper` on a plugin entry in `marketplace.json` set the HTTP headers for that plugin's archive download in Claude Code, but not every header name gets through. Claude Code drops request-routing and client-identity names, such as `Host`, `Cookie`, and `X-Forwarded-*`, from both the listed headers and the command's output. Authentication names such as `Authorization` are kept. The filter covers every entry in a `marketplace.json` catalog.